# Decision guide: where should this support issue go?

The customer-escalation skill in Anthropic's customer-support plugin offers five routes: L1 → L2, L2 → Engineering, L2 → Product, Any → Security and Any → Leadership. L1 means frontline support and L2 means senior support. These questions help in deciding whether to escalate and along which route.

**Is there possible data exposure, unauthorized access, a vulnerability report or a compliance concern?**
Escalate to the security team immediately, whatever your level, because this route skips the normal progression through tiers. Describe what was observed, who or what may be affected, the immediate containment steps taken and how urgent the matter is.

**Do the stakes justify escalating?**
The skill's Impact triggers say to escalate when multiple customers are affected, a production system is down, data integrity is at risk or a security concern exists. Its Business triggers apply when a high-value customer is at risk, a service level agreement (SLA) breach is imminent or has already happened, or the customer requests executive involvement.

**Are you on the front line with an issue that needs more depth?**
Take the L1 → L2 route to senior support or technical support specialists. It suits issues that call for deeper investigation, specialized product knowledge or advanced troubleshooting. Hand over a ticket summary, the steps already tried and the customer context.

**Is the problem a gap or a choice about the product?**
Senior support escalates to product management in four cases: a feature gap is causing customer pain, a design decision is needed, a workflow doesn't match what customers expect, or competing customer needs have to be prioritized. The escalation sets out the customer's use case, the business impact and the frequency of the request, and it adds competitive pressure if that is known.